# Questions about the tabs in Claude Code's `/plugin` panel

The `/plugin` command opens a tabbed panel in a Claude Code terminal session. Each question below leads to one tab.

**Where do I look for a plugin when I don't know its name?**
Use **Discover**, the tab that opens when you run `/plugin` without a plugin name. It lists the plugins offered by your marketplaces, the catalogs that plugins come from. Start typing to search, and press **Enter** on a plugin to see its details.

**Where do I see how many tokens a plugin adds?**
Open the plugin from the **Marketplaces** tab. For a plugin in Anthropic's official marketplace, the details pane can show **Context cost** with two estimates. **Every turn** covers what is added to each message you send, and **When invoked** covers what the plugin's skills and agents add after Claude loads them. Plugins in that marketplace can also show **Last updated**.

**The install summary said `Plugin is now active.`, so why hasn't its MCP server started?**
Check whether the summary continued with a note starting `Its bundled MCP server needs`. That note means the server packaged with the plugin is waiting for you to set its options. Select the plugin on the **Installed** tab and choose **Configure**. Without such a note, `Plugin is now active.` means the plugin is usable in the session.

**Where is the explanation when a plugin fails to load?**
Go to the **Errors** tab. An install summary that includes `The plugin couldn't` or `Part of the plugin didn't load` signals a load error, and that tab states the reason.